`SearchResultBlockParam` from `anthropic.types` appears twice in this Anthropic Python SDK request to the Claude Messages API: once beside the user's question, and once inside a `ToolResultBlockParam` that answers the assistant's `ToolUseBlockParam`. The first is a pre-fetched search result and the second is tool-returned.

```python
from anthropic.types import (
    SearchResultBlockParam,
    TextBlockParam,
    ToolResultBlockParam,
    ToolUseBlockParam,
)

client = Anthropic()

knowledge_base_tool = {
    "name": "search_knowledge_base",
    "description": "Search the company knowledge base for information",
    "input_schema": {
        "type": "object",
        "properties": {"query": {"type": "string", "description": "The search query"}},
        "required": ["query"],
    },
}

response = client.messages.create(
    model="claude-opus-5-6",
    max_tokens=1024,
    tools=[knowledge_base_tool],
    messages=[
        {
            "role": "user",
            "content": [
                SearchResultBlockParam(
                    type="search_result",
                    source="https://docs.company.com/overview",
                    title="Product Overview",
                    content=[
                        TextBlockParam(
                            type="text",
                            text="Acme Dashboard is a monitoring tool for distributed systems.",
                        )
                    ],
                    citations={"enabled": True},
                ),
                TextBlockParam(
                    type="text",
                    text="What does Acme Dashboard do, and what plans is it available on?",
                ),
            ],
        },
        {
            "role": "assistant",
            "content": [
                ToolUseBlockParam(
                    type="tool_use",
                    id="toolu_01A09q90qw90lq917835lq9",
                    name="search_knowledge_base",
                    input={"query": "Acme Dashboard pricing plans"},
                ),
            ],
        },
        {
            "role": "user",
            "content": [
                ToolResultBlockParam(
                    type="tool_result",
                    tool_use_id="toolu_01A09q90qw90lq917835lq9",
                    content=[
                        SearchResultBlockParam(
                            type="search_result",
                            source="https://docs.company.com/pricing",
                            title="Pricing Plans",
                            content=[
                                TextBlockParam(
                                    type="text",
                                    text="Acme Dashboard is available on the Starter and Enterprise plans.",
                                )
                            ],
                            citations={"enabled": True},
                        )
                    ],
                )
            ],
        },
    ],
)
```